A freelance developer, Tomasz, has been hired to audit a bicycle retailer's shopping chatbot. The client wants findings only, with the chatbot's code left as it is. He wonders whether an automated review will begin rewriting things.

With `/review-commerce-agent`, a command in the commerce-builder plugin for Claude Code (repository anthropics/commerce-agents), a review alone ends after Step 3. Steps 1 to 3 map the agent, write the decision record into the project's `CLAUDE.md`, and produce the conversion table. Converting happens in Step 4, and it covers only the rows the user picks.

The command's argument is where the agent's code is and what prompted the review, if known, so Tomasz types the chatbot's path and the client's complaint after the command name. If there were no agent to read, the command would stop and suggest `/scaffold-commerce-agent`, which scaffolds a new agent.